Store Manager for Horoshop by MakeBox is a plugin listed in the Claude marketplace. According to its listing, the plugin lets a seller manage an online store that runs on Horoshop (written Хорошоп in Cyrillic) directly from chat. The listing also states a condition that applies to all of its edits: "You approve every change." A seller using it therefore confirms each modification before it is made to the store.